The font size guidelines in the Pitch Agent's pitch-deck skill, part of Anthropic's anthropics/financial-services repository, give typical sizes and styles for tables and footnotes on slides. Table headers are 10-12 pt bold, the table body is 9-11 pt regular, and footnotes are 8-9 pt italic. The guidelines describe these as typical ranges that should be adjusted based on template specifications.